**Blocking reads just for yourself across a repository in Claude Code**

A developer who wants Claude Code to stay out of certain files, without imposing that on teammates, needs a personal settings file that follows them around the repository. One file is loaded by every CLI session inside the repository regardless of starting directory, apart from cases where Claude Code doesn't use the repository root, Windows being one. That file is `.claude/settings.local.json` at the repository root, and personal `Read` deny rules go in its `permissions.deny` list.